**PUT or PATCH to edit a Managed Agents deployment?**

Neither. The Claude API's Update Deployment endpoint uses POST, at `POST /v1/deployments/{deployment_id}`. The `deployment_id` path parameter is the unique identifier of the deployment you want to change, for example `depl_011CZkZcDH3vPqd7xnEfwTai`. The reference call sends the beta header `anthropic-beta: managed-agents-2026-04-01` with a JSON body holding the fields to change. A successful request returns the updated deployment as a `BetaManagedAgentsDeployment` object, which describes an agent bound to its environment, credentials, initial events and optional schedule.